**Q: I assume that if I tell Claude to copy an event through Blackthorn Forge MCP, it goes straight ahead and I only see the result afterward. Correct?**

No. Cloning an event with Blackthorn Forge MCP comes with a dry-run preview first, which is a preview of the operation before it is carried out. According to Blackthorn, the clone takes seconds. Cloning belongs to the group of tools for events, sessions and tickets in Blackthorn's MCP server for Salesforce, and those tools also let Claude create and update events, ticket types and sessions. One request that Blackthorn offers as typical is "Clone last year's user conference into a new event for October."